# Questions from former users of the Claude Science desktop app

**Where did the app go?**
The standalone Claude Science desktop app has closed. Claude Science now lives in Claude as a set of plugins and interactive viewers, which you use in a chat to analyze data, search the literature, and explore your results.

**What about my earlier work?**
Add it to Claude at claude.ai/move-claude-science.

**My lab is on a Team or Enterprise plan. Can I start right away?**
An Owner of the organization has to turn on Claude Science first, under **Organization settings > Claude Science** at claude.ai/admin-settings/claude-science. An Owner may also have installed the plugins for you. If not, you add them at claude.ai/science.

**Our organization hasn't set it up. How do I ask?**
Provided that your organization allows requests for Claude Science, claude.ai/science lets you select **Request access**, which asks an Owner. Members on a Team plan may also get a **Request access** offer from Claude in a chat on a computer.

**I'm an Owner. Where do those requests show up?**
Open **Organization settings** and look under **Notifications** or **Home** for the **Requests** tab.

**Can I see how it works in Claude before I use my own data?**
Yes. Example sessions are available at claude.ai/science. Open one and send a message at the end of it, and the session continues in your own chat.